Claude Opus 5 accepts disabled thinking within a limited range of effort levels. Effort is the level set through `outputConfig:` in the Anthropic PHP SDK, and on this model it defaults to `high`. At `high` or anything lower, the argument below is valid, which means it works alongside the default effort. At `xhigh` or `max`, Claude Opus 5 answers the same argument with a 400.

```php
// Claude Opus 5: valid at effort high or lower, 400 at xhigh or max
thinking: ['type' => 'disabled'],
```